**Q: I heard new Claude Code users at enterprise companies got some kind of free credit in mid-2026. What was that?**

That was the Claude Enterprise per-seat activation credits promotion, which Anthropic announced in the Claude changelog on June 2, 2026. It gave eligible new users of Claude Code and Claude Cowork $1,000 in usage credits each. The offer was limited to people on usage-based Claude Enterprise plans, and as the "per-seat" name suggests, the amount went to each eligible user individually. An eligible new user of either product on a usage-based Claude Enterprise plan therefore had a personal $1,000 credit allowance.